**Q: A blog post told me to pick a token count for Claude's reasoning on each request. Is that still how people do it in Java with the newer models?**

**A:** For Claude 4.6 and later, the recommended mode in the Claude API Java SDK is adaptive thinking. That covers Fable / Mythos 5/5.1/5.2, Opus 4.6+ and Sonnet 4.6+. You don't choose a token count: on these models Claude decides dynamically whether a request needs thinking and how much of it to do.

```java
MessageCreateParams params = MessageCreateParams.builder()
    .model("claude-opus-5-6")
    .maxTokens(16000L)
    .thinking(ThinkingConfigAdaptive.builder().build())
    .addUserMessage("What is 27 * 453?")
    .build();
```

The fixed count you read about is `budgetTokens(N)`, which belongs to models older than 4.6. It is deprecated on Opus 4.6 and Sonnet 4.6, and it returns a 400 on Fable / Mythos 5/5.1/5.2, Opus 4.7+ and Sonnet 5+.